Sandboxes that fail after Google Kubernetes Engine upgrades itself to a new minor version are a risk for Claude Managed Agents (beta) sessions run by the `cma-sandboxes` Helm chart. The chart needs GKE 1.35 or a 1.36 version at or above 1.36.3-gke.1767000, and upgrades should be done by you, using the install guide's "Upgrading a GKE cluster" steps. What holds the version until then is a maintenance exclusion blocking minor upgrades. It can't extend past end of support for the cluster's minor version, so upgrade before it expires.